A man who owns a small auto repair shop has already looked over each mechanic's hours. Now he wants the whole pay period in one place: how many people, how many hours, how much money, and how it compares with last time.

The payroll-prep skill in Anthropic's Small Business plugin gives him a totals block on its run sheet, the document reviewed before payroll is approved. The template lists the pay period, pay date, number of people, regular, overtime and PTO hours, gross wages, employer taxes, total cash, the prior period's amount with its percentage change, and the number of open flags. The employer tax figure appears only when the payroll provider supplies it. The skill's sample:

```
Pay period      Mar 2 – Mar 15
Pay date        Mar 20

People                    5
Regular hours         182.0
Overtime hours         32.0
PTO hours              16.0

Gross wages       $ 9,840.00
Employer taxes    $   812.00
Total cash        USD 10,652.00

Prior period      $ 8,960.00   (+9.8%)
Open flags                 2
```